A sensitivity table that repeats one number in every cell has a formula that is not varying with its inputs. The fix is to check the cell references and use mixed references such as `$A5` (row input) and `B$4` (column input). A working table holds a formula in each data cell, never a hardcoded figure, displays different values throughout, and moves as expected: a higher exit multiple, for instance, should raise IRR. This guidance for Leveraged Buyout (LBO) models comes from the lbo-model skill in the model-builder plugin of anthropics/financial-services.